Priya runs a nightly inventory sync for a warehouse company. Her job calls tools on a Model Context Protocol (MCP) server at 2 a.m., with nobody around to log in through a browser. She plans to plug in whichever MCP client is handy and expects it to authenticate by itself.

The right fit for her job is the MCP OAuth Client Credentials extension, `io.modelcontextprotocol/oauth-client-credentials`, which lets automated systems connect without interactive user authorization. Her assumption about clients is the weak point, because support for this extension varies from one MCP client to another.

Before committing, Priya should look up her client in the MCP client matrix, which reports current implementation status. She can also build on an official MCP SDK: the TypeScript package `@modelcontextprotocol/client` and the Python package `mcp` both have built-in client credentials support.